The Claude Managed Agents onboarding flow handles every credential in two stages. First it flags the credential at the moment the agent's design makes it relevant, for instance when an MCP server for a third-party service is suggested. Then it collects the credential once, at session setup. At that point the credential binds through `sessions.create()`, and a smoke test exercises it.